**Capping thinking with `budget_tokens` on Claude Sonnet 5.6 or Opus 5.5**

*Planning an upgrade and haven't touched code yet. We currently send `budget_tokens` on some Claude API calls from TypeScript and `disabled` on others. Will both carry over?*

Neither will. Claude Opus 5.6, Claude Sonnet 5.6 and Claude Opus 5.5 take exactly one thinking setting, adaptive. A request to any of the three that sends `disabled` is rejected with a 400 error, and so is a request that sends `budget_tokens`.

Before switching, replace both variants with:

```typescript
thinking: { type: "adaptive" }
```

Removing the `thinking` parameter is the other valid route, because Opus 5 and later and Sonnet 5 and later default to adaptive thinking when it is omitted. The form `thinking: {type: "enabled", budget_tokens: N}` belongs to models older than Opus 4.6 and Sonnet 4.6.